**Limits on `deny_reason` and `reference_id`**

`deny_reason` takes a string of up to 500 characters, and `reference_id` takes up to 50 characters drawn from `[A-Za-z0-9._:/-]`. Null is valid for either. These fields belong to the verdict an AI security server sends back in Inference hooks, which only Claude Enterprise organizations can use. Exceeding the limits doesn't undo a deny. Anthropic truncates a reason that runs long, drops a malformed identifier without notice, and carries out the `action` regardless.